**Q: We already have skills, MCP servers, status lines and settings hooks. Why would Claude Code need mods as well?**

The difference is where the code runs. Settings hooks (shell commands, HTTP requests, or prompts configured in a settings file), skills, status lines, and MCP servers all work from outside Claude Code. Each one either runs a script or gives Claude text or tools.

A mod is a plugin whose JavaScript or TypeScript handlers run inside Claude Code, so it can do things the others can't, such as drawing a pane with buttons or restyling the spinner.

That doesn't mean every job calls for a mod. If a settings hook, a skill, or an MCP server already does what you need, compare it with a mod before you write one.